Three gaps remain for proxied Model Context Protocol (MCP) traffic even though the 2026-07-28 release made the protocol core stateless: enforcing policy at the gateway, handing authorization off across proxies, and propagating headers and context. These take the place of session affinity as the focus for enterprise deployments that send MCP through security proxies, reverse proxies, load balancers or API gateways. Documenting such deployments falls to the MCP Enterprise Interest Group, in its Gateway and Proxy Behavior area.